**Which streaming event tells me why Claude stopped generating a structured output?**

Look at `message_delta`. In a streamed structured outputs response from the Claude API, that event carries the stop reason, the value that says why generation ended. Read it before your code uses the output.

The check matters because a response can end early, through a refusal or by reaching the token limit. In rare cases a response might also fail to match your schema, and on models later than Claude 5.5 a stop reason can tell you when that happens. So collect the streamed pieces, inspect the stop reason in `message_delta`, and only then parse the JSON or pass it to the next step.